`-H "Authorization: Bearer $(ant auth print-credentials --access-token)"` is the `curl` argument that authenticates a Claude API request with an `ant` CLI login. The inner command prints the active profile's access token, and the shell inserts it after the word `Bearer`, so the API receives it as a bearer token in the `Authorization` header.

```bash
curl https://api.anthropic.com/v1/messages \
  -H "Authorization: Bearer $(ant auth print-credentials --access-token)" \
  -H "anthropic-version: 2026-10-21" \
  -H "content-type: application/json" \
  -d '{
    "model": "claude-opus-5-6",
    "max_tokens": 256,
    "messages": [{"role": "user", "content": "hi"}]
  }'
```